While reviewing a colleague's tests for a Claude Code mod, Tomás sees `$` in both the hook code and the test code and assumes they are the same object. That leaves him unsure what the test's calls on `$` actually do.

They are different objects. In a test run by `claude plugin test`, the `$` argument is the test's own `$`, which acts as Claude Code. It isn't the mods API that a hook receives. Each of its methods fires the event of the same name, sends it through the mod's hooks, and resolves to the result. This line fires `tool.call`:

```typescript
await $.tool.call({ tool: 'Bash', command: 'ls' })
```

`$.command.run`, `$.prompt.submit`, `$.session.start`, and `$.turn.complete` work the same way. `$.classic.Stop` and the other `$.classic` methods fire a settings hook event.